While refactoring a payments module in an ordinary `claude` session, Kwame had three other jobs running unattended. Every few minutes he switched screens just to see whether any of them had stopped to ask a question.

Claude Code shows that answer in the prompt footer. In v2.1.205, the footer's `←` hint in a regular `claude` session began counting the background agents waiting on you, for example `← 2 agents`. These are the background sessions, conversations running without a terminal attached, that agent view (opened with `claude agents`, in research preview) lists.

Kwame's company used a third-party provider, and at first his footer still showed only the plain `← for agents` form. Claude Code v2.1.210 closed that gap: the needs-input count appeared on every provider, third-party ones included. From that version on, a glance at the footer told him how many sessions needed him.